When a landscaping-software vendor spun off its irrigation-scheduling product into a second Anthropic organization, the developer's plan was to point the new organization at the Amazon S3 bucket that the original one already uses, with a different folder for each.

That plan fails on a rule of Enterprise Frontier Safeguards (EFS), the beta Zero Data Retention offering in which Claude's Sealed Safety Data (encrypted prompts, responses and model reasoning) is written to storage that the customer owns. Using a bucket ties it to one organization, so two Anthropic organizations can't share it.

The irrigation organization needs a bucket of its own, with its own KMS key. A new AWS account isn't necessary, because several Anthropic organizations can share one. The developer creates the second bucket from a separate CloudFormation stack or a separate Terraform folder, connects it, and leaves the first bucket with the organization that it already belongs to.